A Claude plugin is a folder that can be installed on three surfaces: chat (claude.ai on the web, the Claude desktop app, and the mobile apps), Cowork (tasks in the desktop app), and Claude Code (the terminal, the IDE extensions, and the desktop app's Code tab). Each surface loads a different subset of the folder's components. A component marked "Ignored" for a surface is skipped there. A component marked "Can't be installed" has a larger effect: that surface refuses the whole plugin.